**Worked example: a slow tool and a fast tool on the Messages API**

Suppose a developer builds an app on Anthropic's Messages API with Claude Opus 4.8 and defines two tools. One generates a report and takes a while to finish. The other is a quick lookup. The developer uses async tools, the Claude API feature through which an app can say a tool is still running and supply its result later.

Claude first calls the report tool. The app starts the job, but the report isn't ready, so it answers with a `tool_result`, the reply to a tool call, marked as follows:

```json
"status": "running"
```

The marking tells Claude that the final result is still to come. Claude can keep working instead of stopping, so its response can contain its next tool call, here the quick lookup. When the report is complete, the app sends its final result in a later message. The slow call therefore receives two replies: the running marker first, and the final result afterward.

This exchange is possible because async tools are generally available on the Messages API with Claude Opus 4.8 and newer models. On Claude Managed Agents, the feature is in public beta, for the same range of models. The developer could not use async tools in batch requests, and they are also unavailable to some organizations and platforms.